**Will output change on Claude 4.7+ once we drop the sampling fields?**

My team runs Claude 4.7 and later models, and our lead worries that moving to Claude API version `2026-10-21` means different randomness, since `temperature`, `top_p`, and `top_k` can no longer be sent. Is that a real risk for us?

**Answer:** Not for those models. Claude 4.7 and later models already accept only the default values, so they sample as before. Under `2026-10-21`, a request samples with the defaults of all three parameters, including a `temperature` of 1.0. That matches a `2023-06-01` request that leaves the parameters out. The case that changes is a model that accepts other values, such as Claude Sonnet 4.6, when the request was sending a non-default one. Remove the fields entirely, because even default values return a 400 error.